Amara manages a project with a written list of requirements, a deployment deadline and no clear picture of how the work divides into roles. She wants to know which helper handles which part.

The Agentforce ADLC plugin, listed in the Claude marketplace, includes four agents, each with its own role:

- `adlc-author` writes Agentforce Agent Script (`.agent`) files from requirements.
- `adlc-engineer` is a platform engineer that scaffolds Flow/Apex metadata and deploys agent bundles.
- `adlc-orchestrator` is a plan-mode orchestrator for the Agent Development Life Cycle, the cycle that ADLC stands for.
- `adlc-qa` tests Agentforce agents and optimizes them based on session trace analysis.

Amara's requirements are the input for `adlc-author`, her deployment falls to `adlc-engineer`, testing and optimization belong to `adlc-qa`, and `adlc-orchestrator` is the one that orchestrates in plan mode.